The build job for a comic-shop inventory agent was cloned from an older job. It signs in to AWS as a long-standing user named for deployments and inherits a Bedrock token among its environment settings. The new job deploys Claude Managed Agents on Amazon Bedrock, and it quits before creating anything.

Both inherited pieces conflict with the Anthropic Terraform provider (`anthropics/anthropic`, in beta) when `platform = "bedrock"`. The provider stops if the `AWS_BEARER_TOKEN_BEDROCK` environment variable is set, so the job clears it before calling Terraform:

```sh
unset AWS_BEARER_TOKEN_BEDROCK
terraform apply
```

The AWS identity has to change as well. Terraform must run as an IAM role on this platform, not as an IAM user, so the job switches from the deployment user to a role. The provider block sets `platform`, `aws_region` and `aws_account_id`, without `organization_id`.